**How do I turn on incremental text for a Claude Managed Agents session? I can't find a setting for it.**

You request it on each stream connection. In Claude Managed Agents (beta), add the `event_deltas[]` query parameter to the stream you're reading, repeating it once for every event type you want previewed:

```text
GET /v1/sessions/{session_id}/events/stream?event_deltas[]=agent.message&event_deltas[]=agent.thinking
```

Only two values are accepted: `agent.message` and `agent.thinking`. Anything else returns a 400 error, and so does a request carrying more than 100 values. In the Python SDK, the same opt-in for response text looks like this:

```python
with client.beta.sessions.events.stream(
    session.id, event_deltas=["agent.message"]
) as stream:
    ...
```

Since the opt-in is per connection, include it again whenever you open a new stream.